Breakdown-diagnosis, a skill in Anthropic's Claude for Manufacturing plugin, ranks candidate causes of a machine failure in order of likelihood. Each candidate carries three things: the evidence supporting it, what to check first, and the expected fix with its repair path. The first check is the cheapest and fastest test that would discriminate between this candidate and the next one. The skill identifies that test as the item that saves time and shortens MTTR, the mean time to repair.